**Q: Which current Claude models still honor `ThinkingConfigDisabled` from the Java SDK, and under what conditions?**

`ThinkingConfigDisabled` is the Java config that asks the Claude API to run a request without thinking. For these four models, the result depends on the model and, for one of them, on effort, the level set through `OutputConfig`:

| Model | Effort `HIGH` or lower | Effort `XHIGH` or `MAX` |
|---|---|---|
| Claude Opus 5 | accepted | 400 |
| Claude Opus 5.5 | 400 | 400 |
| Claude Opus 5.6 | 400 | 400 |
| Claude Sonnet 5.6 | 400 | 400 |

Of the four, only Claude Opus 5 can have thinking turned off, and only up to `HIGH`. The other three always think, so remove the disabled config for them and control thinking depth with `.outputConfig(OutputConfig.builder().effort(...).build())` instead.